**Q: Is it possible to run Claude for M365 through our LLM gateway with no gateway token at all? Managing them is a chore.**

Yes. The add-in can send each user's own Microsoft Entra access token to the gateway as the credential, which leaves no separate gateway token to store. Run `/claude-for-msft-365-install:manifest` from the `claude-for-msft-365-install` plugin for the steps.

The option has three requirements:

- a gateway that validates Microsoft Entra tokens
- your own Entra app registration
- the manifest keys `gateway_auth_source=entra`, `entra_sso=1`, `graph_client_id`, and `entra_scope`

Those four keys must be in the manifest itself, since neither a token claim nor a bootstrap response can set them. If your gateway can't validate Entra tokens, a bootstrap endpoint that returns each user's `gateway_token` is the alternative, and it works with Anthropic's Entra application.